**A brand name turning up in an AI answer doesn't always mean it made the shortlist. Does AI Visibility - Automations.app account for that?**

It does, through a skill named ai-visibility-entity-mentions. AI Visibility - Automations.app is a plugin in the Claude marketplace on claude.com, and its listing gives this skill two jobs. The first is to classify entity mentions, meaning the places where a named entity appears. The second is to distinguish shortlist inclusion from incidental matches, so that an entity included in a shortlist is told apart from one whose name only matches incidentally. It is one of the plugin's 14 skills, whose topics include brand mentions and recommendations across AI assistants.